**Q: If I ask Adspirer to build a campaign, it starts running and spending right away, doesn't it? That makes me nervous.**

No. According to the Adspirer listing on the Claude marketplace, new campaigns start paused. The listing states the division of roles directly: "You set the strategy and approve the moves — new campaigns start paused, so nothing goes live without you." The Adspirer agent can plan and build a campaign from an objective you describe in conversation, but the campaign is created in a paused state. Strategy and approval of the agent's moves stay with you.